**Default prefix-binding enforcement by account date**

Prefix-binding enforcement is the Claude API check that a replayed Claude Sonnet 5.5 thinking block still matches the system prompt, `tools` array and earlier messages that produced it. Its default depends on when the account was created. For accounts created on or after August 31, 2026, it is on: replaying a thinking block after changing any of those parts returns a 400 error. For accounts created before that date, enforcement applies only after opting in with the `thinking-binding-controls-2026-08-01` beta header and a `thinking.block_binding.prefix_mismatch_behavior` setting.